Helen administers her company's Claude Team plan. A developer asks her why he can't follow his terminal session from his phone, and a contractor who uses an API key asks whether she can do the same.

Both want Claude Code Remote Control, which keeps a session running on the local machine while you steer it from a phone or browser. It is available on the Pro, Max, Ultra, Team, and Enterprise plans. On Team and Enterprise, an Owner first has to enable the Remote Control toggle in Claude Code admin settings, so the developer needs an Owner to switch it on before he runs `/remote-control`. For the contractor the answer is no while she relies on an API key, because Remote Control doesn't support API keys.